Telling apart the products behind sessions on users' machines is a matter of reading one value in the Compliance API's local session responses. Claude Code is labeled `claude_code` whether it ran in an IDE extension, a terminal or Claude Desktop. Cowork in Claude Desktop shows `cowork`. Two products with beta coverage appear as well: the Claude Science desktop app as `claude_science`, and Claude in Chrome's scheduled shortcuts and classic side panel as `claude_in_chrome`. Claude Enterprise reviewers find these labels in `product_surface`.